**Q: A teammate told me I need a "workspace ID" for Claude Models on Google Cloud (Anthropic managed). Where is it? Also, I don't seem to be allowed into the Claude Console at all.**

The ID is listed in the Claude Console under **Settings > Workspaces**. It starts with `wrkspc_`, as in `wrkspc_01AbCdEf23GhIj`, and each workspace has its own. Since you can't open the Claude Console, ask someone who can to send you the ID. Console access for Claude Models on Google Cloud (Anthropic managed) is controlled by Google Cloud IAM, and of the three predefined roles only `roles/claude.admin` on the project opens it. Holding `roles/claude.user` lets you send messages but doesn't get you into the Console.